**Q: Is there an Adobe plugin for Claude aimed at customer experience work, and where would I find it?**

Yes. Adobe CX Enterprise Coworker is a plugin listed in the Claude marketplace, and its tagline is "Drive CX Workflows". CX stands for customer experience. The listing sits at claude.com/marketplace/plugins/adobe-marketing-agent, so the address uses the words "adobe-marketing-agent" while the displayed name is Adobe CX Enterprise Coworker. From that page, an "Add to Claude" link opens in a new tab and lets you add the plugin to Claude. The listing presents it as a way for marketers and business practitioners to work across Adobe CX Enterprise in natural language.